# Decision guide: what `/code-review` posts to a pull request

The `/code-review` command belongs to the code-review plugin in `anthropics/claude-plugins-official`. After reviewing a pull request, Claude prints a summary of its findings to the terminal. What happens next depends on two questions.

**Was `--comment` provided?** If the argument is absent, the command tells Claude to stop and post no GitHub comments.

**With `--comment`, were any issues found?** If there were none, Claude is told to post one summary comment with `gh pr comment` and stop. The command fixes the format of that comment, including its heading:

```
## Code review

No issues found. Checked for bugs and CLAUDE.md compliance.
```

CLAUDE.md files are the repository's guideline files, which the review checks changes against.

If issues were found, Claude posts an inline comment for each one, with only one comment per unique issue, and each issue must be cited and linked.

**Does the inline comment link to code?** Then the command prescribes a single GitHub link form and asks Claude to follow it precisely. The stated reason is rendering: a link that departs from the form means the Markdown preview won't display correctly.

```
https://github.com/<owner>/<repo>/blob/<full git sha>/<file path>#L[start]-L[end]
```

**How many lines should the link cover?** More than the lines under discussion. The range should be centered on the commented line, with a minimum of one surrounding line on each side. A remark about lines 5 and 6 therefore points to a range beginning at line 4 and ending at line 7.